A platform administrator routes her company's Claude Code traffic through a gateway, a server that passes requests on to the model provider. After she tightens its header rules, developers begin reporting `Extra inputs are not permitted`.

Claude Code sends beta-only body fields, such as `context_management` and tool search's `defer_loading`, together with an `anthropic-beta` header that enables them. The two have to travel as a pair. If a gateway forwards the body but drops the header, the API sees fields it doesn't recognize and rejects the request.

The same error has a second gateway cause: forwarding an Anthropic-format body to an upstream with a different schema, which rejects such fields.

Her logs show the first case, since the new rules strip the header. She configures the gateway to forward the `anthropic-beta` header.